A `halt` entry is the ledger record that openshell-policy (a Claude Managed Agents reference on NVIDIA OpenShell) writes for each step of a stop. The steps are independent: when one fails, the others still run, and nothing retries the failed one. The stop stands regardless, even if no gateway can be reached, and `agentpolicy stop` exits non-zero and names the steps that failed. A ledger that cannot be written, as on a full disk, is a different case. The steps run anyway, but the command reports that the stop is not recorded, so the dispatcher would serve those sessions again.